# Code review: a Python sign-in report built on the Claude compliance feed

This script reads `GET /v1/compliance/activities` from the Claude API's Compliance API. `fetch_pages` is the team's own HTTP helper, which yields successive response pages.

```python
params = {
    "activity_types[]": ["abuse_decision_received",
                         "anonymous_mobile_login_attempted",
                         "apple_watch_login_succeeded",
                         "age_verified"],
    "exclude_activity_types[]": ["account_deleted"],
    "limit": LIMIT,
}
for page in fetch_pages(params):
    for activity in page["data"]:
        merged[activity["id"]] = activity   # collapses repeats across orgs
    if len(page["data"]) < LIMIT:
        break
```

**Blocking: conflicting filters.** `activity_types[]` cannot be combined with `exclude_activity_types[]`. Drop the exclusion, because the inclusion list already omits that type.

**Blocking: exit condition.** A short page can arrive with `has_more` set to `true`. Use:

```python
    if not page["has_more"]:
        break
```

**The comment on `merged` is wrong.** Some sign-in, failed sign-in and sign-out activities, and some changes to the parent organization's security settings, apply to several organizations and are recorded as one copy for each. Every copy has its own `id`, so keying on `id` does not collapse copies gathered from different organizations. `organization_id` and `organization_uuid` show which organization a copy went to.

**`age_verified` is retired.** The feed no longer records age verifications. The filter value returns only activities recorded earlier, so the report will show no new ones.

**Labels.** Describe the other three accurately. `abuse_decision_received` means an external anti-abuse service reported a consequential decision about a sign-in or sign-up attempt. `anonymous_mobile_login_attempted` records an attempt at anonymous mobile login. `apple_watch_login_succeeded` means a user's Apple Watch was signed in to Claude through the Claude app on their iPhone.